`budget review` contains a space, `<budget>` is an XML tag, and `anthropic-budget` uses a reserved word, so none can identify a custom Agent Skill in its frontmatter on Claude Platform. `budget-review` works, being made only of lowercase letters and a hyphen; numbers would be fine too. The other reserved word is `claude`, and the maximum length is 64 characters. All of these constraints apply to the `name` field in the YAML frontmatter of `SKILL.md`.